Anthropic's case study on Factory reported a 3x reduction in code churn among the results of the company's Droids, which are AI systems powered by Claude that automate labor-intensive software development tasks for enterprises. The case study also said the Droids saved Factory's customers millions of dollars across each step of the software development lifecycle.